**Q: Claude Tag posted "This channel is open to more than one Slack workspace." I take that to mean every workspace in the channel is paired to our Claude organization, correct?**

Not necessarily. The notice does appear when all the Slack workspaces sharing a channel belong to your Claude organization, but Claude Tag also posts it in a channel shared with an unpaired workspace, meaning a Slack workspace that isn't paired to any Claude organization. In that case, people from the unpaired workspace may be able to use Claude under your organization. To know which situation applies, look at which workspaces share the channel and whether each one is paired, because the notice alone doesn't tell you.